**My test email went through. How can I tell that the running self-hosted Claude Managed Agents servers have actually loaded the mail settings?**

Read the startup log and look for this line:

```text
risk detection digest email: on
```

Finding it confirms that your self-hosted Claude Managed Agents servers use the email settings. It answers a different question from the `check-mail` test command, which reports whether the SMTP server accepted a message.

Because email settings are applied by restarting the server, check the log from the startup that followed your change. With the test emails accepted and the log line present, the next step is to turn on risk detection for your agents.